**How to prepare unattended Claude Code runs for version 2.1.281**

Claude Code 2.1.281 (September 23, 2026) changed three things that matter when no one is at the keyboard. Run `claude --version` to see the installed version, then work through these steps.

**1. Switch system prompt flags on self-hosted runners.** Runners began passing system prompts to Claude Code as private files instead of command-line text, which stopped large prompts from failing the launch. Any wrapper or `command` hook that appended a prompt flag had to move to the file variant:

| Before | After |
|---|---|
| `--system-prompt` | `--system-prompt-file` |
| `--append-system-prompt` | `--append-system-prompt-file` |

**2. Leave the `rm` timeout on.** Under `--dangerously-skip-permissions` and in auto mode, the prompt for a dangerous `rm` started waiting 2 minutes. With no answer, the command was denied with a hint to rewrite it, and the session continued. Setting `CLAUDE_CODE_DISABLE_DANGEROUS_RM_TIMEOUT=1` turned the timeout off, so check that an unattended job's environment does not set it.

**3. Choose the auto mode classifier explicitly.** The classifier is the review step that auto mode applies to actions. With this release, `CLAUDE_CODE_AUTO_MODE_SERVER` also took effect on a direct Anthropic API connection. To opt in to the server-side classifier:

```bash
export CLAUDE_CODE_AUTO_MODE_SERVER=1
```

A value of `0` opted out instead, and the local classifier then counted toward usage.